To pull the words out of a Claude API response streamed over raw HTTP as Server-Sent Events, look for JSON payloads shaped like this one:

```
{"type":"content_block_delta","index":0,"delta":{"type":"text_delta","text":"Hello"}}
```

The new text, "Hello", lives at `delta.text`. Two type fields confirm that a payload holds incremental text: the inner `delta.type` equals `text_delta`, and the outer event type is `content_block_delta`.